# Worked example: tracing data through one Claude Science session

This example follows a researcher through a session in the Claude Science desktop app, version 0.1.75. The standalone app has since closed (access ended December 16, 2026, or January 8, 2027 for Enterprise), and Claude Science is now in Claude.

**1. She dictates a question.** Audio streams to Anthropic's speech-to-text service only while she is dictating. If the app can't use that service, dictation doesn't start. Versions before 0.1.75, in a browser such as Chrome or Edge, fell back to the browser's built-in speech recognition, and the browser's vendor then processed the audio.

**2. Claude reads a PDF and replies.** The request behind every response goes to Anthropic over TLS, signed in with her Claude account. It carries the conversation so far, which now includes her prompt and the PDF's contents. Anthropic keeps it as a model-call log.

**3. A web search runs.** Anthropic's web search service receives the query and runs it through a third-party search provider that appears on Anthropic's subprocessor list.

**4. A connector from the claude.ai connector directory is called.** Anthropic hosts this connector, so the call passes through Anthropic's connector service, just as in claude.ai.

**5. A job goes to her SSH host.** The job and its files travel straight from her computer without passing through Anthropic. Traffic to a Modal account, scientific model endpoints, cloud storage, or the external services that local connectors, sandboxed code, and remote jobs call is also direct.

**6. Claude responds about the results.** Command output and connector results in the conversation are part of this next request, as are any images Claude is shown and recalled memory facts.